Leaving the desk doesn't interrupt Claude's work on a physical machine, provided that machine stays powered on and awake with Claude Desktop open. Those are the running conditions for computer use, through which Claude clicks and types in apps in Claude Cowork and Claude Code (beta; Pro, Max, and Ultra plans; macOS and Windows). A complex multi-step workflow may not succeed on the first attempt, and running it a second time is sometimes necessary.